Before a platform engineer named Idris lets his team adopt a rule-checking add-on for Claude, he wants to know at which moments it runs and where it finds its instructions.

For the hookify plugin from anthropics/claude-plugins-official, the answer is four generic hooks, each tied to one event:

- **PreToolUse** runs before any tool executes, such as Bash, Edit or Write.
- **PostToolUse** runs after a tool executes.
- **Stop** runs when Claude wants to stop working.
- **UserPromptSubmit** runs when the user submits a prompt.

The specifics live in configuration files rather than in the hooks. When one of the hooks runs, it reads the files matching `.claude/hookify.*.local.md` and checks whether any rule matches the current operation. To see what hookify will check in a project, Idris reads those markdown files.